**Refused characters in Claude Code skill names**

Claude Code's name check applies to the command name of a skill or custom command and to the `name` field in a skill's frontmatter. It refuses names that hold characters such as a zero-width space, a control character, a private-use or unassigned character (an icon-font glyph is one example), a character that changes the direction of nearby text, `<`, or `>`. Blanks are restricted as well. One plain space between words is accepted, while a no-break space, two spaces in a row, and a space at the start or end are refused.